**Decision guide: matching a search problem to a skill in Google Search Console – Automations.app**

Google Search Console – Automations.app is a Claude marketplace plugin made up of read-only Search Console skills. This guide covers three of them and starts from the symptom that a site owner sees.

**Clicks or impressions from Google Search have gone down.**
Choose `gsc-click-drop-diagnosis`. According to the plugin's listing, it investigates a click or impression decline and considers demand, rankings, CTR and coverage changes. CTR, or click-through rate, is clicks relative to impressions. Post-migration changes are also within its scope, so it fits a drop that follows a site migration.

**Pages are shown often but seldom clicked.**
Choose `gsc-ctr-opportunities`. It prioritizes items that combine high impressions with low CTR, and those items can be whole pages or query–page pairs, where a pair is one search query taken together with one page. The skill also drafts title or snippet improvements that can be tested.

**The Page indexing report shows exclusions or a changing trend.**
Choose `gsc-page-indexing-triage`. It interprets the trends and exclusions in Search Console's Page indexing report by template, and it separates exclusions that are expected from those that point to indexing problems.

**When CTR seems to be involved in more than one way.**
Two of these skills mention CTR, with different purposes. In `gsc-click-drop-diagnosis` it is one of several things examined while explaining a decline. In `gsc-ctr-opportunities` low CTR, alongside high impressions, is the criterion for deciding which pages or pairs to work on first.